**Making room for the reply after the reasoning**

To get text out of a Claude Fable 5.2 request that keeps stopping right after its `thinking` block, either give it more tokens or have it think less deeply. More tokens means a larger `max_tokens` value in the Messages API request, since thinking counts toward that limit. Less depth means a lower effort level. Both approaches address a response that ends with `stop_reason: "max_tokens"` and no written answer.